Andrew Filev, founder of the AI coding agent company Zencoder, aimed to change how enterprise teams approach software development, according to Anthropic's case study. His goal was for AI to become a natural extension of what developers already do instead of another system to wrangle. In his words: "Zencoder wants to change how software gets built by automating the boring stuff so you can focus on what matters."